Some `Unable to resize image` errors in Claude Code report a dimension limit or a size limit that the attached image exceeds. Two examples:

```text
Unable to resize image — dimensions exceed the 2000x2000px limit and image processing failed. Please resize the image to reduce its pixel dimensions.
Unable to resize image (… raw, … base64). The image exceeds the … API limit and compression failed. Please resize the image manually or use a smaller image.
```

In both cases Claude Code's automatic resizing did not succeed. Resize or recompress the file yourself until it is under the limit the message states, then attach it. The pixel figure can differ from `2000x2000px`.